The OnePay listing in the Claude marketplace names three example situations for using the OnePay integration with Claude: reviewing last month's budget, analyzing a category of spending, and saving up for a next milestone. For each of them, the listing says OnePay gives Claude real-time access to the user's data so that the user can review their financial life in one place.